**Q: New to this. People keep mentioning "connectors" for Claude in PowerPoint. What are they, and why would I want one?**

Connectors are integrations with tools like Google Drive, Notion or Confluence. They let Claude read from those platforms and write to them directly. In the Claude for PowerPoint add-in, connectors are one way to bring context into your presentation, and uploading files with the plus button is another. A connector helps when the material for your deck already lives in one of those tools. If your project notes are in Notion, for instance, Claude can read them through the connector while you work on the slides.